**Project tag values in reports: four explanations**

A project tag, part of a beta feature managed through the Claude Admin API, may appear in a report with its previous value or with none. Start with timing: if you changed the tag recently, check the report again later. If the change wasn't recent, look at three other causes: the usage came before the tag, the usage has no project, or the project was upgraded.